**Locating titles and URLs of Claude's search results**

An application using Claude's built-in web search tool on Google Cloud's Vertex AI may need the title and URL of each page that a search returned, for example to build a reference list. Those two values belong to the individual results, each of which is a `WebSearchResultBlock`. To find the search results overall, the application looks in the response for the block that contains them, the `WebSearchToolResultBlock`.